`phone_voicemail:write` and `phone_voicemail:write:admin` are Zoom classic OAuth scopes for viewing and managing call voicemail information, your own in the first case and all users' in the second. The `classic-scopes.md` reference in the Zoom plugin, part of Anthropic's knowledge-work-plugins repository, associates each of them with the same two APIs: Delete a voicemail and Update Voicemail Read Status.